A school-timetabling product builds its requests from a settings object, and the serializer writes `null` for anything left unset. Registering the calendar service's key on Claude Managed Agents fails with a 400 every time.

The cause is `injection_location`, the field of a vault's `environment_variable` credential that picks whether the secret is substituted into request headers or bodies. An explicit `null` is rejected, both for the object and for either field. Each of these returns 400:

```json
"injection_location": null
```

```json
"injection_location": { "header": true, "body": null }
```

The serializer should omit unset values instead. A 400 also comes back when a create or update would disable both locations, because a credential must keep at least one enabled. Once a call succeeds, the response always contains both `header` and `body` with their resolved values, which lets the product confirm what was stored.